Sam works on a headless build server with no OS keychain. He sees a storage warning when he connects to an MCP server, then nothing on later commands, and guesses that his tokens live only in memory.

They are on disk. On a keychain-less host, the MCP Inspector's mcpdo tool (v2) falls back to the shared `secrets.json` file, which is plaintext unless he supplies a key. It never picks the memory store automatically: its front-end commands and its background daemon are separate processes, so a per-process store could not carry a token from one to the other.

An explicit setting still wins:

```bash
export MCP_INSPECTOR_SECRET_STORE=memory
```

The silence after the first warning does not mean the storage changed. mcpdo prints the store warning once per `connect` rather than on every command.